A spreadsheet assistant answers a string of mostly unrelated questions in one conversation. The reasoning Claude did about a pivot table ten turns ago is rarely useful for the current formula question, and the developer doesn't want to keep paying for it.

Thinking block clearing on the Claude API removes thinking blocks, which hold Claude's reasoning, from earlier turns. Blocks that stay in the context are billed as input tokens at the length of the full thinking, so removing them reduces that spend.

Two costs come with it. Claude loses the cleared reasoning, which matters if a user returns to the pivot table. The prompt cache also misses from the first cleared block, so if the app uses prompt caching to get earlier turns at the cache read rate, the developer has to weigh those misses against the tokens removed.